**Q: If a skill in Anthropic's Small Business plugin passes against test fixtures, missing data shouldn't trip it up in real use, right?**

That doesn't follow, according to the plugin's "Absent is not zero" file (`small-business/shared/absent-is-not-zero.md` in the knowledge-work-plugins repository). It says the missing-data defects it catalogues show up against real connectors, the live links to a business's tools, and not against fixtures, the prepared sample data used in tests. The reason it gives is structural: "fixtures are complete by construction, and real data is full of holes." A fixture never presents the gap, so a test built on one never exercises it. The file adds that a hole reads as good news unless the skill is told otherwise.